**Q: Pre-warmed standby runners that never get work: any way to make them quit?**

Use `--exit-if-unused-min`. In Claude Code self-hosted environments (public beta on Team and Enterprise plans), standby runners are the ones your `spawn-runner` hook starts for pre-warming requests, ahead of any specific session. Pass the flag to those runners:

```bash
--exit-if-unused-min 60
```

With this example, a standby that never takes a session exits after 60 minutes. If `--min-idle` is set, you get a replacement for the exited standby unless it was surplus. For that reason, choose a value well above your boot time.